Which buckets has a given customer registered? A platform running Enterprise Frontier Safeguards (EFS) with a customer-held bucket and key gets the answer from the Claude Admin API. The request is a GET, it carries an Admin API credential, and its path is `/v1/organizations/external_storage`. When searching the Admin API for this lookup, use the name that the API gives these buckets: External Storage.